Mid-conversation system messages, meaning system messages placed partway through a conversation in the Messages API, are generally available (GA) on five platforms: the first-party Claude API, Claude Platform on AWS, Amazon Bedrock, Google Cloud Vertex AI and Microsoft Foundry. The supported models are Claude Opus 5, Opus 5.6, Opus 5.5 and Opus 4.8; Claude Fable 5, Fable 5.1 and Fable 5.2; Claude Mythos 5, Mythos 5.1 and Mythos 5.2; Claude Sonnet 5.6 and Sonnet 5.5; and Claude Haiku 5.5. Claude Sonnet 5 does not support them. On Bedrock, the InvokeModel API covers fewer models and the Converse API covers none.